`.apiKey` authenticates the Claude for Foundation Models Swift package (beta) with a Developer API key scoped to one workspace. It is meant for development only. A key placed in a shipped app can be extracted by anyone, who can then make requests billed to your account. Before release, replace it with App Attest (`.appAttest`) or a proxy on your own back end (`.proxied`).

```swift
ClaudeLanguageModel(name: .sonnet5, auth: .apiKey("YOUR_API_KEY"))
```